Record management is the Zoho CRM connector capability that covers the records stored in Zoho CRM. Through it, Claude can create, read, update, and delete records in any module. The connector's Claude marketplace listing adds two further abilities: running bulk operations, and working with related records, such as the contacts and deals that sit under an account.